**`google_cloud::ClientBuilder::from_env()` accepts overrides in Rust**

`google_cloud::ClientBuilder::from_env()` is the builder where the beta Rust client for Claude Models on Google Cloud (Anthropic managed) takes a project and workspace ID in code. Values given to its `.project()` and `.workspace_id()` methods win over the environment. Java follows the same pattern with a camelCase method name, as this fragment shows:

```java
GoogleCloudBackend.builder().fromEnv()
    .project("reports-prod")
    .workspaceId("wrkspc_...")
```